The business development lead at a mid-sized engineering firm has four questions before next quarter's planning meeting. Which public projects are worth pursuing? Who else will bid? Which companies could join the firm on a larger bid? And where is each agency putting its money?

GovTribe's listing in the Claude marketplace describes a use for each question. According to the listing, GovTribe "brings U.S. procurement intelligence into your AI workflow." It names four things users can do with it: find relevant opportunities across federal, state and local agencies; analyze vendor competition; explore teaming partners, meaning companies to bid alongside; and track agency spending patterns.

The scope in GovTribe's description is the United States, at all three levels of government. The lead can add GovTribe through the listing's "Add to Claude" button and work through the four questions from Claude.